**What decides if earlier reasoning survives a switch**

A 200 response after changing models says nothing about whether the new model saw the previous `thinking` blocks. Claude Fable 5.1 uses reasoning replayed from Claude Opus 5, yet Claude Opus 5 goes without reasoning replayed from Claude Fable 5.1, and the Claude API completes both requests (behavior as of 2026-09-03). The factor separating the two outcomes is the direction of the switch, upgrade or downgrade.